**Porting note: keeping refusal fallback when a C# app changes platform**

Our chat application was written against the Claude API with the Anthropic C# SDK, and it now has to run through `AnthropicFoundryClient` as well. One feature has to be rebuilt: refusal fallback, which passes a declined request to another model.

**What we had.** Both server-side forms ride on the beta messages call with `Betas = ["server-side-fallback-2026-07-01"]`. With `Fallbacks = new Default()`, a decline in a category that has a recommended fallback is re-served by that model within the same call, and a decline in any other category remains a refusal. The array form, `Fallbacks = new([new("claude-opus-4-8")])`, names the models itself; the `new(...)` wrapper is there because a bare list doesn't compile on the request.

**Why it doesn't carry over.** Those forms are documented only for the Claude API and Claude Models on Google Cloud (Anthropic managed).

**What replaces it.** On other platforms, the `Handlers` property of the platform's client receives a `BetaRefusalFallbackHandler` from the `Anthropic.Helpers` namespace. The shape is shown here on `AnthropicClient`:

```csharp
new AnthropicClient {
    Handlers = [new BetaRefusalFallbackHandler { Fallbacks = [new("claude-opus-4-8")] }]
}
```

On the handler, the bare list is the correct syntax. Each conversation gets its own state object, which is put in scope around the calls:

```csharp
var fallbackState = BetaFallbackState.Create();
using (fallbackState.Use())
{
    // calls for this conversation
}
```

**Known limit.** A `claude-sonnet-5-5` request that sends `between_tools` can't use the handler, so we check for that combination before porting a code path.